**Questions and answers: administering role-based permissions on Claude Enterprise plans**

**What are role-based permissions for?**
They serve two purposes in a Claude Enterprise organization. The first is controlling which features and connectors particular teams or groups of members can access. The second is delegating specific admin access, like billing or user management. Both replace a setup in which everyone has the same permissions.

**Does the person doing the setup have to be an Owner?**
Not for all of it. Owner or Primary Owner access works, and so does a custom role that has Identity & Access set to Manage. Two kinds of step ask for more than that custom role. Only the Owner role can enable features at the organization level, and changing member roles requires User Management set to Manage.

**Can our finance staff manage billing without being made Owners?**
Yes. An admin delegation role hands over part of administration without granting the Owner role. A "Finance" role, for instance, can grant Billing access while including no chat or Claude Code capability, because a custom role with admin permissions doesn't need any user capabilities. The opposite holds too: a role with user capabilities needs no admin permissions.

**Can one role hold both kinds of grant?**
It can. An "Engineering Lead" role might grant Claude Code together with Analytics view access.

**Is the "chat" capability in a role the same as a "Chat + Claude Code" seat?**
No. "Chat + Claude Code" names a seat type found on legacy dual-seat Enterprise plans. The "chat" capability is a separate setting in custom roles. It determines chat access for every member whose role is set to "Custom", whether or not the plan is dual-seat.